**I want my Claude Code skill to run separately from my main conversation, but I need its result before the turn ends. How do I set that up?**

Combine two `SKILL.md` frontmatter fields. `context: fork` runs the skill in a forked subagent context. By default that subagent runs in the background, because the `background` field defaults to `true`. Set `background: false` and Claude Code waits for the subagent's result in the turn that invoked the skill.

```yaml
---
name: deploy
description: Deploy the application to production
context: fork
background: false
---
```

The `background` field applies only when `context: fork` is present. To choose which subagent type handles the forked skill, add the `agent` field as well.